**Why would a tool-using turn get further in a Claude batch than over a normal request? Is it a different agent engine?**

It is the same engine. The worker behind the Message Batches API runs the identical server-side agentic loop that the synchronous Messages API runs when a request uses server tools such as web search or code execution. What differs is the connection. A batch has no open connection to maintain, and for that reason the loop can go through more iterations within a single turn before it stops and returns `stop_reason: "pause_turn"`. A pause is still possible in a batch, so your result handling should check for that stop reason and continue any turn that did not complete.